**Two reviewers can click "approve" on the same tool call in our UI. The second one sometimes sees a spinner that never stops. We're on self-hosted Claude Managed Agents 0.20.0. Why?**

Your UI is probably waiting for a `session.status_idle` event that may never come. Release 0.20.0 changed what happens with a repeated answer: if a tool call is already closed, then approving it, denying it, or sending a result for it might produce no idle event.

The first reviewer's approval closes the call, which makes the second click a repeated answer. Change the client so that it doesn't wait for `session.status_idle` after answering a call that's already closed.